**Q: My plan is to route every request in my app through an orchestrator LLM with workers, since it's the most flexible setup. Any reason not to?**

Yes, there are three cases where the Claude Cookbook recipe on the orchestrator-workers pattern (December 19, 2024) advises against it. In this pattern one LLM plans subtasks and worker LLMs carry them out. For simple tasks with a single output, that machinery is unnecessary complexity. When latency is critical, it works against you, because the multiple LLM calls add overhead. And when the subtasks are predictable enough to define beforehand, simpler parallelization is the better choice. Reserve the pattern for complex requests where the right subtasks depend on the input, or where you need several distinct approaches.